**Continuation headers in Tenant Restrictions**

Continuation headers let a Tenant Restrictions allowlist for Claude (Enterprise plans and Console organizations) span several header lines when it is too long for one line on the proxy platform. Appending `;n=K` to the base header's value declares the total number of lines, and the remaining organization UUIDs go in numbered headers from 1 through K-1:

```
anthropic-allowed-org-ids: <org-uuid>,<org-uuid>,...;n=K
anthropic-allowed-org-ids1: <org-uuid>,<org-uuid>,...
...
anthropic-allowed-org-ids{K-1}: <org-uuid>,<org-uuid>,...
```

At most 10 header lines are allowed (K ≤ 10), holding at most 500 UUIDs in total.